**`theme.set does not know the attribute "sound"`**

This error means the Claude Code version in the Claude Desktop app's Code tab is too old for theme sound. A mod's `$.theme.set` call with `sound` fails this way on versions before v2.1.329, and the session's title bar shows no speaker button. Run `/status` in the Code tab to see the version. If it is older, update the Desktop app and start a new local session. A missing button can also mean the mod never loaded, so check that as well.